For a person who wants to get a team ready for the move from single-player to multiplayer AI, Claude Academy has a starting point that covers both the benefits of the change and the preparation for it. It belongs to the AI Fluency collection, is marked beta, and carries the title "Building effective human-agent teams".